**Prerequisites for `authFlow: broker` on a managed MCP server? Claude Desktop on 3P, mixed fleet with Macs and Linux machines.**

The value `broker` in `oauth.authFlow` runs Entra sign-in for that `managedMcpServers` entry through the OS identity broker. It needs all of the following:

- The `oauth` object sets `tenantId`, `clientId` and `scope`.
- The device is Entra-registered.
- On macOS, the device has Company Portal.
- The app registration lists the broker redirect URIs.

Only commercial and GCC tenants are supported; for other tenants, do not set `tenantId`. Your Linux machines will sign in with the system browser, which is what happens wherever the broker is not available.

```json
{
  "oauth": {
    "tenantId": "<tenant-id>",
    "clientId": "<client-id>",
    "scope": "api://<app-id>/<scope>",
    "authFlow": "broker"
  }
}
```